**Same arguments for both rate limit lists?**

*I want a single Python function that fetches Anthropic rate limits for either the org or a workspace, forwarding the same kwargs. Will that work?*

Handle them separately, because the two Admin API calls have different shapes in the Python SDK. The organization list takes `model` and `group_type` arguments, and the workspace list takes the workspace's ID:

```python
client.beta.organization.rate_limits.list(model=..., group_type=...)
client.beta.organization.workspaces.rate_limits.list(workspace_id)
```

Branch on whether a workspace ID was supplied, then call the matching accessor. Both lists support pagination, and the Python iterator fetches further pages for you.

One version detail matters when you parse results. On API version `2026-10-21`, the `group_type` query parameter is unchanged, but the response field of that name is gone and `group.type` replaces it.